**Does Claude Enterprise delete old chats after 30 days by default?**

*Q: I've always assumed our Claude Enterprise chats get wiped after 30 days automatically. Nobody here ever touched the retention settings. Am I right that the old stuff is already gone?*

A: No, the retention controls have not removed it. On a Claude Enterprise plan, chat and project data is retained indefinitely by default. Time-based deletion starts only once a custom retention period has been set for the organization. The 30-day figure you remember is the shortest custom period that can be chosen, and it is not a default. If your organization wants older chats and projects removed on a schedule, a Primary Owner or Owner has to set a period and save it. Saving immediately and permanently deletes whatever falls outside that period.